`clean_gone`, from the commit-commands plugin in anthropics/claude-plugins-official, deletes each [gone] branch (one deleted on the remote that still exists locally) at the end of every pass through its loop, once any worktree has been dealt with:

```bash
echo "  Deleting branch: $branch"
git branch -D "$branch"
```

Earlier in the same pass the script echoes "Processing branch: $branch", and it echoes "Removing worktree: $worktree" when it removes a worktree.